`context_management.applied_edits` is a field in Claude API responses that reports what tool-result clearing did. When the `clear_tool_uses_20250919` edit (beta `context-management-2025-06-27`) fires and replaces old tool results with placeholders, the field shows how many tool uses were cleared and how many tokens were freed. Reading it across test runs makes the effect of each configuration of `trigger`, `keep` and `clear_at_least` directly observable.